**Check prompts and tool calls** is an Inference hooks switch for Claude Enterprise that is on by default. While it's on, Anthropic sends prompt frames to the organization's AI security server, the endpoint that returns allow or deny verdicts. This matters for the beta file checks: after the server allows an uploaded file, a prompt frame can contain text extracted from that file. Leaving **Send file content** off doesn't prevent this, because that switch governs only what goes into file frames, the messages that describe uploads.